The `infringement-triage` skill in the ip-legal plugin of Anthropic's claude-for-legal repository lists eight trademark confusion factors for Claude to walk. They are similarity of marks (sight, sound, meaning, commercial impression), similarity of goods or services (an expected-source test, not identity), channels of trade, consumer sophistication, strength of the senior mark, intent, actual confusion, and likelihood of expansion or bridging the gap, meaning whether the zones overlap commercially.